# Design note: what null means in Claude Enterprise cost rows

Our warehouse loader ingests rows from `GET /v1/organizations/analytics/cost_report`, the legacy cost endpoint for Claude Enterprise organizations (API key scope `read:analytics`; new integrations use `GET /v1/organizations/analytics/cost`). A null in these rows can mean "not grouped by this dimension" or "grouped, but no value exists". We store the request's `group_by[]` list beside each row so the two cases stay distinguishable.

| Field | Values | Null even when grouped |
|---|---|---|
| `context_window` | `0-200k`, `200k-1M` | Rows with no pricing tier, such as code execution |
| `inference_geo` | `global`, `us` | Region unset; `inference_geos[]=not_available` matches these rows |
| `model` | A name such as `claude-opus-5-5`, as accepted by `models[]` | Cost not attributed to a model, such as code execution or some flat fees |
| `slack_channel_id` | A Slack channel | Usage outside Slack, some Claude Tag (Claude in Slack) usage with no channel recorded, and usage recorded before channel attribution was enabled |

All four are null when their dimension is absent from `group_by[]`, and so is `speed`, whose values are `fast` and `standard`.

Two columns follow other rules. `token_type` needs both `group_by[]=token_type` and a `cost_type` of `tokens`, and it is null in every other case. We accept five values: `cache_creation.ephemeral_1h_input_tokens`, `cache_creation.ephemeral_5m_input_tokens`, `cache_read_input_tokens`, `output_tokens` and `uncached_input_tokens`.

`requests`, the number of API requests in a row's scope, turns null when the grouping includes `cost_type` or `token_type`. The loader never writes zero in its place and reads the count from the ungrouped response. On sandbox and code-execution rows, which carry `product: null`, the number represents execution spans, not HTTP requests.